**I've got one plugin in my Claude Code marketplace. How do I list a second one? Do I need another marketplace file?**

One file is enough. A Claude Code plugin marketplace keeps its catalog in `.claude-plugin/marketplace.json`, and each plugin you distribute is a single object in that file's `plugins` array. To offer a second plugin, append a second object with its own `name` and `source`:

```json
{
  "name": "my-marketplace",
  "owner": { "name": "Your Name" },
  "plugins": [
    { "name": "my-first-plugin", "source": "./plugins/my-first-plugin" },
    { "name": "my-second-plugin", "source": "./plugins/my-second-plugin" }
  ]
}
```

A marketplace can list as many plugins as you like, one object apiece. After editing, run `claude plugin validate ./my-marketplace` in your shell to check the JSON syntax, the required fields and each entry.